Mei maintains a Model Context Protocol (MCP) server for a warehouse inventory system. Clients hold long-lived subscription streams open to it, and during maintenance her server just drops them silently. She has also considered using the same "stop" message to abort slow ordinary requests from the server side.

The MCP 2026-07-28 specification settles both questions. When a server tears down a subscription stream, it MUST send `notifications/cancelled` referencing the ID of the `subscriptions/listen` request behind that stream. So before closing a stream, Mei's server owes the client that notification with the listen request's ID in `requestId`.

Her second idea is ruled out. Servers MUST NOT send `notifications/cancelled` for any other purpose, so every cancellation notification her server sends must reference a `subscriptions/listen` request in order to terminate that subscription stream.